For her book club's chat bot, a hobbyist programmer wants Claude to read the reviews that members link, opening no more than five pages per question. She is unsure which field takes the long dated string and which takes the short one.

She needs the web fetch tool, a server tool that the API runs during the request. The versioned identifier `web_fetch_20250910` belongs in `type`, `name` is simply `web_fetch`, and `max_uses` sets the cap. In the Anthropic Python SDK:

```python
import anthropic

client = anthropic.Anthropic()

response = client.messages.create(
    model="claude-opus-5-6",
    max_tokens=4096,
    messages=[
        {
            "role": "user",
            "content": "What does the review at https://example.com/review say about the ending?",
        }
    ],
    tools=[{"type": "web_fetch_20250910", "name": "web_fetch", "max_uses": 5}],
)
print(response)
```

The five fetches are counted per turn, and failed ones use up the allowance. A turn resumed with a resumption token (Resumable Messages, in beta) can exceed the cap.